**Q: Two scvi-tools problems: an import error on one machine, NaN training loss on another. First things to try?**

The quick-diagnosis table in the scvi-tools troubleshooting guide, part of Anthropic's bio-research plugin, lists both symptoms. For the import error, the likely cause is missing dependencies, and the quick fix is this install command:

```bash
pip install scvi-tools[all]
```

For a training loss that comes out as NaN (not a number), the table names bad data or the learning rate as the likely cause. Its quick fix starts with the data: check for all-zero cells and all-zero genes, meaning cells or genes that have no counts at all. The table presents these as likely causes, so they are the first checks to make on each machine.